A contractor building a logistics dashboard keeps his own customer numbers, such as `CUST-4471`, in a database column. He is about to request a Verification Portal link for one customer from the Claude API and isn't sure which identifier belongs in the request address.

The Claude API's Create Action URL endpoint, which makes a link that sends a user profile's end customer to the Verification Portal, has exactly one path parameter: `user_profile_id`. It is a string holding the ID of the user profile that the action is for, and such IDs look like `uprof_...`. The contractor therefore needs the profile's `uprof_` ID in that slot:

```
POST /v1/user_profiles/{user_profile_id}/action_urls
```

In a shell script, he can store that ID in a variable and call `https://api.anthropic.com/v1/user_profiles/$USER_PROFILE_ID/action_urls`.